**Self-check: files and permissions in a self-hosted sandbox**

These exercises cover self-hosted sandboxes for Claude Managed Agents (beta). The *worker* is your process that serves sessions, and it keeps a local copy of each attached memory store under `/mnt/memory/`.

**1. A `bash` command alters a file in the local copy of a `read_only` memory store. What does the next tool call read?**
It reads the altered file, and so do later calls for as long as the worker serves the session. The worker does not put the original back on its own.

**2. During that same period, the file receives a new version in the store. What happens locally?**
At its next sync, the worker replaces the local file with the store's new version, and the local alteration is gone.

**3. Your process user can write to a directory of deployment scripts that happens to be mounted. Can a tool write there?**
Yes. Tool executions inherit whatever permissions your process has. Mount only directories the tools require, and give the process user least privilege.

**4. The worker process dies before its teardown runs. What is left under `/mnt/memory/`?**
The working copy remains. Removing it is your job, not Anthropic's.

**5. Two sessions use one shared filesystem. Who keeps their memory copies apart?**
You do. Isolation between sessions on a shared filesystem, and the permissions on the `/mnt/memory/` path, belong to the party that hosts the sandbox.